# Predict the outcome: six WIF Admin API requests

Each request below goes to Claude Platform's Workload Identity Federation (WIF) endpoints from a CI workload. The workload holds a federated token, which carries the `org:admin` scope and acts as a service account. A federation rule binds an issuer (a registered OIDC provider) to a service account. Decide whether each request succeeds before reading the answer.

**1. Create a service account named `Inference Worker`.**
It is not allowed. Names are limited to lowercase letters, digits and hyphens (`^[a-z0-9-]+$`), 1 to 255 characters, and must be unique among resources of that type in the organization. `inference-worker` fits the pattern.

**2. Create a `workspace:inference` rule with no workspace setting.**
The request is incomplete. It needs a `workspace_id`, which enables the rule in that workspace at once, or `applies_to_all_workspaces: true`.

**3. Update a service account that is already `admin`, sending `organization_role` as `admin` again.**
A federated token cannot do this, even though the role would not change. Setting that role on any service account, new or existing, takes an interactive token from a user login or the Claude Console.

**4. Archive a service account that a live rule targets.**
The response is `400`. Archive the rule, then the account. Issuers referenced by a live rule behave the same way.

**5. Archive an issuer that was archived yesterday.**
It succeeds, because archiving is an idempotent soft delete.

**6. List issuers with default parameters and look for that archived issuer.**
The request succeeds, but the issuer is absent. Adding `include_archived=true` brings it into the results.